Diego is writing a Model Context Protocol (MCP) server that lints a codebase, and the server needs to know which project folders to work on. An older tutorial shows him a dedicated protocol feature for this.

That feature is MCP Roots, and a new server SHOULD NOT adopt it. Roots was deprecated in specification revision 2026-07-28 by SEP-2577. Its earliest removal is the first revision released on or after 2027-07-28; that is when it becomes eligible for removal, and the Core Maintainers may remove it later.

The migration path offers three ways to pass directories or files: tool parameters, resource URIs, or server configuration. Diego could have his lint tool take the folder as a parameter, or set the folder in the server's configuration. Servers already built on Roots SHOULD switch to one of these three before the earliest removal.